`claude-opus-5-6` is a Claude model ID for which the Anthropic SDKs provide a named constant, and the spelling of that constant depends on the language. Java, PHP and Ruby write it in upper case with underscores, each with its own prefix and separator, while Rust writes it in mixed case.

| SDK language | Constant |
| --- | --- |
| Java | `Model.CLAUDE_OPUS_5_6` |
| PHP | `Model::CLAUDE_OPUS_5_6` |
| Ruby | `Anthropic::Model::CLAUDE_OPUS_5_6` |
| Rust | `Model::ClaudeOpus5_6` |